Helical de novo binder designs tend to show the same few problems from one panel to the next: they may lack both Trp and Tyr, so routine concentration measurement at 280 nm does not work; they may place labile Asn/Asp motifs in the interface; and alanine-heavy stretches may make them look hydrophobic on sequence scales. This list of three recurring issues is given in `binder-gauntlet/backtests.md`, the back-tests page of Anthropic's Binder Gauntlet guide.